**Q: I assumed the AthenaHQ plugin for Claude was read-only, just dashboards in chat form. Is that so?**

No, it can change your workspace as well as report on it. AthenaHQ, a platform for measuring and improving how brands appear across AI answer engines, lists workspace management among the key capabilities of its Claude plugin. Authorized users can create and manage eight kinds of item from Claude: prompts, topics, locations, tags, saved views, brand facts, content pillars and tracked URLs. Tools such as `create_topic`, `create_location` and `create_saved_view` appear in the plugin's tool list. Access covers only the organization and websites available to the authenticated AthenaHQ account.